**Turning an image file into a string that Claude accepts**

The `data` field of a base64 image block in the Claude Messages API carries an encoded string, so a picture on disk needs converting first. Three steps do it in Python: read the file in binary mode, base64-encode the bytes, and decode the output as UTF-8 text. The encoding call is `base64.standard_b64encode`, shown here feeding the finished block:

```python
import base64

with open("image.png", "rb") as f:
    image_data = base64.standard_b64encode(f.read()).decode("utf-8")

block = {
    "type": "image",
    "source": {"type": "base64", "media_type": "image/png", "data": image_data}
}
```